**Finding answers to "How is Claude doing?" in Claude Code telemetry**

The rating prompt that asks "How is Claude doing?" in Claude Code can be tracked through OpenTelemetry. Events from that prompt are labeled `"session"` in the attribute identifying which survey produced them, `survey_type`. What the user chose is recorded on `responded` events, in the `response` attribute. Both fields are part of the `claude_code.feedback_survey` event.